Asking for shorter responses is a prompting technique that reduces latency on the Claude API, since fewer generated tokens mean a faster reply. The developer directly tells Claude to be concise, or to reduce its verbosity if the output is unwantedly long. Large language models count tokens instead of words, so a paragraph or sentence limit is more effective than an exact word count or word limit.